# Worked example: taking a Claude Code plugin from folder to teammate

Priya is building a Claude Code plugin named `my-plugin`. A plugin is a directory of components loaded as one unit, and hers holds a manifest and one skill:

```
my-plugin/
  .claude-plugin/plugin.json
  skills/review/SKILL.md
```

The manifest sets the plugin's name, and the skill runs as `/my-plugin:review`.

**While developing.** Priya doesn't need a marketplace yet. She uses the `--plugin-dir` flag, which loads a plugin directly from its folder, and tries the skill as she works on it.

**When sharing.** To let teammates install the plugin by name, she creates a marketplace. This is a repository or directory with a `.claude-plugin/marketplace.json` file in it, and the file lists plugins along with where to fetch each. She isn't opening a hosted store. The marketplace is a catalog that tells Claude Code where `my-plugin` can be found.

**How it is classified.** For her teammate Tom, Priya's marketplace is third-party. That tier takes in every marketplace that lacks one of Anthropic's official or community names, even when a coworker or one's own organization publishes it.

**On Tom's machine.** Tom adds the marketplace and installs the plugin. For `/my-plugin:review` to be runnable, three layers must each have the plugin:

1. His settings, which record added marketplaces and enabled plugins, must include it.
2. It must be on disk in `~/.claude/plugins/`, where Claude Code keeps what it has fetched and installed.
3. His session must have loaded it, which occurs at startup or on a plugin reload.

Tom installed it partway through a session, so he reloads plugins before running the skill.